**Choosing a listing call for an organization report (Anthropic Go SDK)**

A Go program built on anthropic-sdk-go can pull several kinds of organization data. This guide matches a need to a method. Every method here is called as `List(ctx, params)`, sends a GET request, and returns an error alongside a `*pagination.PageCursor`, the SDK's page type, holding the item type named.

*If the report covers chat projects,* use `client.Organization.Analytics.Apps.Chat.Projects.List` with `anthropic.OrganizationAnalyticsAppChatProjectListParams`. It queries /v1/organizations/analytics/apps/chat/projects and yields `anthropic.AnalyticsProjectActivity` items.

*When connectors are the subject,* the call is `client.Organization.Analytics.Connectors.List`. Pass it `anthropic.OrganizationAnalyticsConnectorListParams`; it reads /v1/organizations/analytics/connectors and returns `anthropic.AnalyticsConnectorActivity`.

*For plugin activity,* choose `client.Organization.Analytics.Plugins.List` and `anthropic.OrganizationAnalyticsPluginListParams`, which target /v1/organizations/analytics/plugins and produce `anthropic.AnalyticsPluginActivity`. The similarly named `client.Organization.Plugins.List` is a different method: it calls GET /v1/organizations/plugins and returns `anthropic.Plugin` items.

*Skill activity* belongs to `client.Organization.Analytics.Skills.List`, taking `anthropic.OrganizationAnalyticsSkillListParams`, calling /v1/organizations/analytics/skills and paging through `anthropic.AnalyticsSkillActivity`.

*Artifact activity* has its own method, `client.Organization.Analytics.Artifacts.List`. Its params are `anthropic.OrganizationAnalyticsArtifactListParams`, its path is /v1/organizations/analytics/artifacts, and its items are `anthropic.AnalyticsArtifactActivity`.

*If the question is about spend limits instead of activity,* leave the `Analytics` branch. The organization's effective spend limits are found at `client.Organization.SpendLimits.Effective.List`, which accepts `anthropic.OrganizationSpendLimitEffectiveListParams`, calls GET /v1/organizations/spend_limits/effective and returns a `*pagination.PageCursor[anthropic.SpendSummary]`.